Turn-scoped system messages serve as the fallback when a Claude agent stops writing progress updates partway through a turn. Progress updates are short notes between tool calls, displayed through a Messages API beta on models such as Claude Opus 5.5. Ask for them in the system prompt first. If the turn goes quiet anyway, have the app keep a count of tool-calling steps that passed without an update, and then send a turn-scoped system message that asks Claude for one.